Sixteen Zoom APIs change calendar data: six for events (insert, quick add, import, update, move, delete), three for calendars (create a secondary calendar, update, delete one a user owns), three for entries in the user's own calendarList (insert, update, delete), three for ACL, or access control list, rules (create, update, delete), and one that patches the authenticated user's calendar settings. The Zoom plugin's classic scopes reference in anthropics/knowledge-work-plugins assigns this set to both `calendar:write` and `calendar:write:admin`.